A warehouse assistant lets Claude call a function that creates a shipment, with parameters for destination, weight, and carrier. Malformed arguments used to crash the handler. The developer also built a progress panel that ticks off each argument as it streams, and the panel assumes the arguments always come one by one.

Strict tool use on the Claude API solves the first problem: setting `strict: true` on a tool guarantees schema validation on tool names and inputs. It is one of the two structured outputs features, alongside JSON outputs.

The panel's assumption needs to go. When the response is streamed, strict tool inputs can be delivered in either of two ways: one parameter at a time, or all together at the end of the call. The streaming code should handle both, for example by showing a general "preparing shipment" state until parameters appear, then rendering however many have come.